Buyers at the Scale stage want to assess a product on technical terms, so a sales deck and a Loom video are no longer enough, in the view of Anthropic's Founder's Playbook. What they need is material such as sandbox tenants, API references, interactive demos, technical one-pagers and integration documentation. The same assets let selling continue asynchronously while the founder is occupied elsewhere, for example in board meetings. The playbook says the tool that can build this product marketing infrastructure is Claude Code.